**`trash_email_thread` and `untrash_email_thread`**

`trash_email_thread` and `untrash_email_thread` are a pair of Zoom Mail API operations that move an email thread in opposite directions. The first moves the specified thread to the TRASH folder, and the second moves it out of the TRASH folder. Each is a `POST` request, listed under the Threads tag in the Mail reference of the Zoom plugin (anthropics/knowledge-work-plugins).

```
POST /emails/mailboxes/{email}/threads/{threadId}/trash     # trash_email_thread
POST /emails/mailboxes/{email}/threads/{threadId}/untrash   # untrash_email_thread
```